**Memo to service owners: audit your rules before we leave 0.17.0**

Our self-hosted Claude Managed Agents deployment is moving from release 0.17.0 to a new release, and one identity provider is switching from HTTP to HTTPS as part of that. The items below apply to any upgrade from 0.17.0 or earlier. Please check each one that touches a service you own.

**Rules that mention the issuer's URL.** Add the HTTPS URL wherever the old URL is matched. A deny rule that you overlook stops applying without any error. Look in four places:

- the rules and grants of our own authorization service
- rules on the `actor_iss` claim of agent tokens
- rules on headers filled with `from: creator_issuer`
- rules on `principal.issuer` in callback requests for short-lived tokens

**Rules on an agent token's `sub`.** The format of this claim changes, and a deny rule written for the old format silently matches nothing. Switch to `agent_id`, and add `iss` if your service trusts several issuers. Where `sub` is unavoidable, match both today's value and the new form, which ends with `/issuers/<tenant>/agent/<agent-id>`. The tenant is normally `default`.

**Lifetime checks.** New tokens gain an `nbf` claim that is 15 seconds earlier than `iat`. Measure any lifetime limit from `iat`. Leave `nbf` optional while a rollback is possible, since the old release doesn't send it.

**Issuer entries for shared providers.** GitHub Actions and Google are examples of providers with one `issuer_url` for every customer. Outsiders can get valid tokens from them, which leaves our `roles` entries as the only barrier. Startup of the new release rejects some unsafe entries and misses others, so each such entry must be changed to follow the rules for providers shared with other organizations.